**Q: I've built n8n automations for years. My understanding is that the n8n plugin for Claude goes beyond running existing workflows and can also build and test new ones. Correct?**

Yes. The plugin's Claude marketplace listing says you can "create and test automations", and four of its tools serve that purpose:

- `create_workflow_from_code` creates a workflow from code.
- `validate_workflow` validates a workflow.
- `prepare_test_pin_data` prepares pin data for a test.
- `test_workflow` tests a workflow.

Creating, validating and testing therefore each have dedicated tools in the n8n plugin. These four are listed separately from `execute_workflow`, the tool for running a workflow.